**Q: Claude.ai or Claude Code for a performance problem: which one?**

It depends on scope, according to Anthropic's October 6, 2025 article "Optimize code performance quickly." The article recommends Claude.ai, the browser interface, when you are investigating a specific slow function, validating an optimization approach, or need quick analysis without environment setup. It also calls Claude.ai ideal for sharing optimization ideas with others or getting second opinions on performance tradeoffs. Claude Code, the agentic terminal coding tool, is its recommendation for performance challenges that span multiple files or require architectural changes.